**Q: Our team often debates one topic in several Slack channels at once. I understand that the Slack plugin's `find-discussions` command is meant to pull those together and flag what got decided. Is that right?**

That's right. The `find-discussions` command, from the partner-built Slack plugin in Anthropic's knowledge-work-plugins repository, includes both instructions in its step on presenting results. One says to "Group related discussions together if they span multiple channels." The next says to "Highlight any conclusions, decisions, or unresolved questions." Claude is therefore told to place related conversations from different channels side by side, and to call out three kinds of outcome: what people concluded, what they decided, and which questions are still unresolved.